Trap 2 in the QuickBooks report traps file of Anthropic's Small Business plugin is a profit-and-loss response whose top-level summary contradicts its own rows. In the file's example, the rows give an `Expenses` total of `USD 984,590.63`, while the summary shows `totalExpenses: 0`, `summaryBreakdown.expenses: 0`, `grossProfit` equal to total income and `grossProfitMargin: 100`. `netIncome` is correct, as it is computed from the real expense figure. The error therefore stays invisible unless a skill directly reads `totalExpenses`, `grossProfit` or `grossProfitMargin`.